Porting a repository mount from Python to another SDK language means adjusting field names in Claude Managed Agents (beta). Java and PHP write the token and directory fields as `authorizationToken` and `mountPath`. C# and Go use `Type`, `AuthorizationToken`, `MountPath` and `Checkout`, and they differ on the address: `Url` in C#, `URL` in Go. All of these map to the five fields of the `github_repository` session resource. Two of them must be present, `type` with the value `"github_repository"` and `url`. The other three, `authorization_token`, `mount_path` and `checkout`, can be omitted.